**The coordinator's agent list is sent whole**

A coordinator's agent list names the agents it works with under the `coordinator` multiagent type, the only one available in Claude Managed Agents on Amazon Bedrock (beta). Updating the coordinator replaces that list. When one listed agent gets a new version, for example after a move to `always_ask`, the update that names the new version has to contain every agent on the list, including those that didn't change.